**Q: We're on Claude Enterprise, and a connector shows up as blocked from requests even though I never called any "block" endpoint. How did that happen, and will it time out?**

A Connector Request Block, which keeps members from asking for a given directory connector in claude.ai, can come from three places:

1. A call to the Set Connector Request Block endpoint in the beta Connectors API.
2. A Connector Request (a member's ask for a connector) that was denied with `block`.
3. An owner who declined the connector with a block in claude.ai.

Since you didn't call the Set endpoint, the block may have come from a denial with `block`, an owner's decline, or someone else's API call. It will not time out: a Connector Request Block does not expire once set.